The BambooHR listing in the Claude marketplace names tools for hiring and for time off. Its hiring tools for Claude include `get-applications`, `get-application-details`, `create-application-comment` and `get-job-summaries`. Among its time off tools is `create-time-off-request`. The listing's description says that Claude can review applicants in the pipeline and submit and approve time off requests.